**Rolling out Claude enterprise search: answers for new members**

Enterprise search gives Claude for Work (Team and Enterprise) organizations a dedicated project, "Ask Your Org", for searching company tools. These are questions that members tend to raise when it appears in their sidebar.

**Which apps does it run in?**
It is available wherever regular projects are. The search project works fully in the Claude web app, Claude Desktop, and Claude Mobile on iOS and Android.

**Are searches exempt from usage limits?**
No. Search queries in the project count toward the plan's standard usage limits, as other projects and conversations do.

**Must I stick to the connectors suggested during onboarding?**
No. The guided onboarding recommends a few connectors (integrations with work tools), but you can add others that are available through Settings > Connectors. You can also add custom connectors if your organization permits it.

**Can coworkers read what I searched for?**
No, unless you manually share the conversation. Search project conversations are private to you, like your other Claude conversations. On Enterprise plans, however, they follow the organization's data retention policies.

**How do I remove search results?**
Delete the conversation that contains them, because results are retained with their associated chats. Enterprise organizations may apply custom data retention policies to every conversation, including the ones in this project, so check with your organization Owner for the details.